**Q: What do I pick in Claude Tag for an API that does machine-to-machine OAuth? And which one is Salesforce?**

A Claude Tag custom connector has two credential types for server-to-server OAuth: **OAuth 2.0 JWT bearer** and **OAuth 2.0 client credentials**. Choose whichever matches how the service authenticates. Salesforce uses **OAuth 2.0 client credentials**.

Both are options for **Credential type** once you select **Custom connector** in the **Add a connector** dialog. Don't confuse **OAuth 2.0 JWT bearer** with the separate **Bearer** type, which is meant for API keys and OAuth bearer tokens and covers most SaaS REST APIs.